**What `thread_unsupported_request` counts toward 4**

`thread_unsupported_request` is the code on the 400 error that the Claude API returns when a request with `thread` (message threads, beta) goes over 4 `cache_control` breakpoints. The count includes the top-level `cache_control` as one. It also includes breakpoints that the create request put on `system` and `tools`, which count again on every continue request even though those fields are not resent. Breakpoints on messages stored in earlier turns are left out of the count. A single breakpoint above 4 is enough to cause the error.